**What limits an MCP server's inline interactions**

A Model Context Protocol (MCP) server can embed interactions with the client inside a response through `IncompleteResult`, the structure that SEP-2322 (MRTR) uses for this purpose. What it may embed, and what else it may include in the response stream, depends on what the client declared for that very request. SEP-2575, the Final stateless proposal created 2025-06-18, locates that declaration in `RequestMetaObject`, under the key `io.modelcontextprotocol/clientCapabilities`. Any changes after finalization are documented in the current specification instead.